Lena has an MCP server (a tool server connected to Claude Code) running a long job in the background. Midway through her own work, the job pops up a question she isn't ready to answer, and she presses Esc, worried that she has just sent the server a refusal.

In Claude Code 2.1.325, Esc on a background MCP task's question means "answer later". Nothing is sent to the server, and the question stays in `/tasks`, where she can return to it. The same release also tells Claude when an MCP task is waiting for the user's answer, so Claude can point her to `/tasks` if the job is still waiting on her.